Inside a furniture maker's factory network sits a server that reports the status of each custom order. A developer wants a Claude agent to answer "where is my table?" questions from it and reads that Claude Platform has MCP tunnels for this. With a tunnel, an agent's requests travel from Anthropic through a tunnel edge to a proxy the company runs, and on to the company's own MCP server.

Before planning the rollout, the developer needs to know the feature's status. MCP tunnels on Claude Platform are in research preview, and trying them requires asking for access first. The request goes through the form at https://claude.com/form/mcp-tunnels. The furniture team should submit that form before building the cloudflared and proxy stack. Organizations on Claude Enterprise have their own separate guide for MCP tunnels.